**Q: My understanding is that Netflix lets each team sort out its own way of giving AI tools good context, with nothing shared. Is that how the Anthropic webinar with Netflix puts it?**

No, the webinar's description points toward a centralized approach. The description of "Scaling AI Agent Development at Netflix: Production Insights with Claude Sonnet 4.5" says that Netflix's internal AI infrastructure strategy "delivers quality context through centralized infrastructure, configuration management, and rigorous evaluation frameworks." Those are the three means it names: infrastructure that is centralized, management of configuration, and frameworks for evaluation. The webinar is an on-demand session on claude.com, presented by Netflix engineering leaders and Anthropic's Applied AI team, about scaling AI-powered productivity across 3,000+ developers.